**Getting `@claude` replies without writing a workflow from scratch**

To have Claude answer `@claude` mentions in issues and pull requests, a ready-made workflow file can go straight into `.github/workflows/`. With an `ANTHROPIC_API_KEY` secret, it works as committed. With a subscription token saved as `CLAUDE_CODE_OAUTH_TOKEN`, one edit is required, which replaces the `anthropic_api_key` line:

```yaml
claude_code_oauth_token: ${{ secrets.CLAUDE_CODE_OAUTH_TOKEN }}
```

The file to copy is `examples/claude.yml`, in the Claude Code GitHub Action's repository, `anthropics/claude-code-action`.